**Memory conflict: definition**

A conflict, in Claude Managed Agents self-hosted sandboxes (beta), is a memory that changed in the memory store and also in the sandbox since the previous sync. Deleting a memory counts as changing it, so a deletion on one side plus an edit on the other is a conflict too. When the store is attached with `access: "read_write"`, the worker, meaning the process on your host that syncs stores, resolves the conflict at the next sync.